**Q: Zoom Video SDK on React Native: what order do things happen in?**

The `zoom-video-sdk-react-native` skill in the Zoom plugin (anthropics/knowledge-work-plugins) summarizes the lifecycle in six steps:

```
init -> listeners -> join -> helpers -> leave -> cleanup
```

Initialization comes first, and event listeners follow it, ahead of joining the session. Helpers, the wrapper's APIs for features such as audio, video and chat, come after the join. The sequence ends with leaving the session and then cleanup, which is listed as its own final step. This order is the summary of the skill's Lifecycle Workflow page, `concepts/lifecycle-workflow.md`, which is also one of its "Start Here" documents.